**Want to sign out of Claude Code but keep my browser and phone logged in to Claude. Is "log out of all sessions" my only choice?**

No, and it's the wrong tool for this. Logging out of all active sessions would sign you out of Claude Code, but it would take your browser and phone with it. To log out of Claude Code alone and stay signed in everywhere else, remove its authorization token instead. If you authenticated into Claude Code with your Claude account, look for those sign-ins in Settings > Account, among your other sessions. If they aren't listed there, open Settings > Claude Code and click the trash can icon to remove the token.